**AWS in the name doesn't tell you the operator**

A team that buys through AWS can end up with either of two operators for Claude Managed Agents (beta). If AWS runs the service, the team is on Amazon Bedrock. If Anthropic runs it, the team is on Claude Platform on AWS. A team working through Google Cloud also gets Anthropic as the operator, on the platform called Claude Models on Google Cloud (Anthropic managed).